**Smallest valid `github_repository` resource for a Managed Agents session? I'd rather not set fields I don't need.**

Give it the `type`, the `url` and the `authorization_token`. In Claude Managed Agents (beta), the entry goes in the `resources` array of CreateSession, and both the URL and the token are required:

```json
"resources": [
  {
    "type": "github_repository",
    "url": "https://github.com/owner/repo",
    "authorization_token": "ghp_..."
  }
]
```

`mount_path` is optional and defaults to `/workspace/<repo-name>`, which for this URL is `/workspace/repo`. Set it when you want another location. Leaving out `checkout` gives you the repository's default branch. To choose a branch, add `"checkout": {"type": "branch", "name": "main"}`, or use `{"type": "commit", "sha": "..."}` for a commit.